**Two Claude models, one transcript, different counts. Could earlier reasoning explain it?**

*I pass a long conversation to `messages/count_tokens` with the thinking blocks from older assistant replies left in. The total seems to depend on which model I name.*

Earlier reasoning is one possible cause. Thinking blocks from previous assistant turns are handled according to the model. If the model keeps all prior turns, those blocks count toward `input_tokens`. If the model keeps only the last turn, the API strips the older blocks and they add nothing to the count. Thinking in the current assistant turn counts either way.

The tokenizer can also contribute, because the Claude token counting endpoint counts with the tokenizer of whichever `model` you pass. Always count against the model that will receive the real request.